**A developer asks:** I decoded a token from our SPIFFE issuer and see `sub` and `aud`, but no `iss` or `iat`. Good enough for the Claude API?

**Answer:** Not yet. Anthropic's Workload Identity Federation needs `iss` and `iat` on top of `sub` and `aud`. The gap is easy to miss: the spec for JWT-SVIDs (SPIFFE identities as signed JWTs) mandates neither claim, so a conformant issuer can omit them. `sub` and `aud` are consistent across implementations, while the other two depend on your configuration. Set up your issuer to populate both. On SPIRE, the `jwt_issuer` server setting controls `iss`, and `iat` is added automatically. The `iss` value must equal the `issuer_url` you register for the Anthropic federation issuer.